**Why a user keeps a Claude role after removal from one directory**

An admin removes someone from the Okta directory, yet the person still holds a role in Claude. That happens when a second SCIM directory, for instance Microsoft Entra's, lists the same address and still grants the role. With two directories in play, the highest matching role in the mappings table wins regardless of which one supplies it. The cause is that centralized management identifies people by email address and treats both entries as a single person. Multiple identity providers is a beta for parent organizations on Enterprise plans and Claude Platform.